**A 403 despite having inference permission**

A developer's invoice-parsing worker calls Claude Platform on AWS, the Anthropic-operated platform accessed through an AWS account. Its IAM role allows `aws-external-anthropic:CreateInference`, yet requests fail with a 403 `permission_error`. The message names an action beginning with `sts:`.

The role lacks an AWS STS permission. The Claude Platform on AWS gateway calls STS as the calling principal to obtain a JWT, a signed token that it forwards to Anthropic. For that reason, every principal that calls the API needs both of these actions:

- `sts:GetWebIdentityToken`
- `sts:TagGetWebIdentityToken`

If either one is missing, the request fails with the 403, even when the `aws-external-anthropic` actions are granted. The error message names the denied action, which shows what to add. Switching from SigV4 signing to an API key would not help, because the requirement holds for both authentication methods. The fix is to grant both actions to the worker's role.